Invoices, contracts, delivery notes, HR files, scans and phone photos do not have to be uploaded into a chat for Claude to work on them, according to one listing in the Claude marketplace. The user connects a company account instead, the files remain where they are stored, and Claude handles them in place. This arrangement comes from PaperOffice, a document management plugin, and the place where the documents stay is PaperOffice itself.